Creating, getting, editing, appending to and marking notes are the actions in the tool names `create_note`, `get_note`, `edit_note`, `append_to_note` and `mark_notes`. Adding a comment appears as `add_comment`, while listing activity and changes appears as `list_activity` and `list_changes`. These eight names belong to the tool list published in the Claude marketplace for Jetpost, a shared-inbox plugin for a user, their team and their AI.